Every quarter, Tomás copies numbers out of company filings into a spreadsheet by hand before he can start thinking about them. He would rather have the figures arrive directly in his conversation with Claude.

That job belongs to the Retrieve phase of a financial analysis workflow in Claude, the first of three phases (Retrieve, Analyze, Create). Here Claude pulls data from integrated sources, including Daloopa for SEC filings and fundamentals and S&P Global for comprehensive market data. What comes back is the factual foundation for the later analysis.

Tomás should check one thing first: using each provider's data may require a separate subscription or API key from that provider. With the integration enabled, he names the source in his prompt, beginning with "Using Daloopa" for fundamentals or "Using S&P Global" for market data.